Because the Anthropic SDK for Rust must build with neither reqwest nor tokio, only code under the `reqwest` and `rt-tokio` features may name those crates. The HTTP client and the timer are reached through a seam, `src/transport/`. Headers, retries, deadlines, redirects and error mapping are handled in a single request loop that all methods pass through, `src/dispatch/`. Each resource's handle and methods are in `src/resources/`, while the params for those methods and the models sit in the mirroring `src/types/`.